`client.beta.messages` is the interface to use for on-demand compaction in the Anthropic Python SDK. The feature, a Claude API beta under `compact-2026-09-04`, returns a signed `compaction` block that later requests send back. Code that calls `client.messages` and serializes blocks itself must use `to_dict()` or `model_dump(exclude_none=True)`. A plain `model_dump()` adds `citations: null` and `text: null` to the block, and the API rejects it. With `summary` as the response from a `client.beta.messages.create` compaction call, the content is reused directly:

```python
history = [{"role": "assistant", "content": summary.content}]
```